Claude Platform on AWS is covered by Access Transparency, so a human view of covered content by Anthropic personnel generates an `anthropic_access` event. Anthropic's Compliance API is where that event is delivered. AWS CloudTrail does not receive it. To read the Activity Feed on Claude Platform on AWS, the Compliance API must be turned on, and the IAM policy must allow `ListComplianceActivities`.